**How does one running copy of my Zoom App find out that the other copy has linked up?**

Listen for `onConnect`. In the Zoom Apps SDK that event fires when the other instance of the same Zoom App connects, where the two instances are the one in the main Zoom client and the one inside a meeting. The zoom-apps-sdk skill of the Zoom plugin in Anthropic's knowledge-work-plugins repository registers the listener like this:

```javascript
zoomSdk.addEventListener('onConnect', (event) => {
  console.log('Other instance connected');
});
```

The example also includes `'onConnect'` in the `capabilities` list given to `zoomSdk.config()`, and both instances call `zoomSdk.connect()`.